`versions.retrieve`, under `client.organization.plugins` in the Python SDK, fetches one plugin version, an immutable snapshot of the files from a single upload. It calls the Claude Enterprise Plugins API and needs the `read:plugins` scope. The positional argument is a version ID or `"latest"`, and the plugin is named with the `plugin_id` keyword. The returned version has fields including `id` and `manifest_version`.

```python
import anthropic

client = anthropic.Anthropic()

version = client.organization.plugins.versions.retrieve(
    "latest",
    plugin_id="plugin_01Hq3vX8kZcN2mB7pR4tY9wL",
)
print(f"id: {version.id}")
print(f"manifest_version: {version.manifest_version}")
```